**Keeping type safety when one field is untyped**

*I like the compile-time checks of the Anthropic Go SDK, and I'd hate to rebuild a whole request as a `map[string]any` because of a single undocumented field. My understanding is that it's all or nothing. True?*

It isn't. One call can carry typed parameters and undocumented ones together. Fill in the params struct as usual and append `option.WithJSONSet()` to the call. The `Foo` types below are made up for illustration and aren't part of the SDK:

```go
params := FooNewParams{
	ID: "id_xxxx",
	Data: FooNewParamsData{
		FirstName: anthropic.String("John"),
	},
}
client.Foo.New(context.Background(), params, option.WithJSONSet("data.last_name", "Doe"))
```

`ID` and `FirstName` come from the struct. The option adds the untyped `data.last_name` field, addressed by an sjson path, to the same JSON body.